An MCP task on a remote server survives your exit from Claude Code. An MCP task is a long job, such as a build, that a Model Context Protocol server runs itself, and when you exit without backgrounding the session, the remote server keeps working on it. You have two ways to handle this. Stop the task in `/tasks` before leaving if you don't want it to continue, or resume the same session later to pick it up again.